**Q: People keep telling me to "use compaction" for my Claude agent. What does it do? Just chop off the oldest messages?**

Compaction summarizes rather than truncates. It is a context engineering strategy that distills the contents of the context window into a high-fidelity summary, and the agent carries on from that summary. The aim is to let the agent continue with minimal performance degradation once the conversation gets long. "Minimal" is not zero, so it is worth probing what survives the summary for your own workload.

Long analytical conversations are the problem it fits. Anthropic's API provides it first-party as server-side compaction, and Claude Code uses compaction in production for long conversations.